**My harness keeps losing Claude's earlier reasoning somewhere. What should I log to figure out which edit causes it?**

Record the exact request bodies your app sends to the Claude API for a few ordinary conversations. On models with preserved thinking, such as Claude Fable 5.1, Opus 5.5+ and Sonnet 5.5+, each `thinking` block carries a `signature` recording the system prompt, tools and messages that came before it, and editing that history invalidates the block. Finding the edit takes every request of the conversation, in the order sent, as the JSON that went over the wire. Keep the assistant turns complete, with their `thinking` blocks and `signature` values exactly as the API returned them. Diffing consecutive bodies then shows where already-sent content changed.